**Q: Some of our Claude Academy enrollment records come back with no course name. Is that a bug? And which of the two IDs is the course?**

A null `course_title` is expected behavior. In a `BetaAcademyEnrollment` object, returned by the Claude API's beta List Academy Enrollments endpoint (`GET /v1/organizations/academy/enrollments`), `course_title` holds the course's current title in English, and it is null when the course is no longer offered to your organization.

The prefixes tell the IDs apart. `id` starts with `acen_` and is the tagged ID of the enrollment itself, as in `acen_01HXYZABCDEFGH`. `course_id` starts with `acco_` and identifies the course, as in `acco_tk9do23ky8ac`. For grouping by course, `course_id` suits better than a title that can be null. The endpoint serves only Claude Enterprise organizations without HIPAA readiness enabled.